About 20% in relative terms was the best accuracy gain that researcher Joe Renner had seen from any new model on the finance AI company Hebbia's test of question answering and citation finding over financial documents. The citation match measure stayed roughly where it was. Renner's explanation, which he holds as a belief, is that the model understands the evidence it finds better. The model that produced this result, reported in July 2026, was Claude Fable 5.